**Q: I've already put `betas` on the Anthropic provider itself. My understanding is that setting `betas` on `anthropic_beta_bedrock_memory_stores` replaces those, so I'd have to repeat them and also add the Managed Agents value. Correct?**

No, the argument is additive. In the Anthropic Terraform provider's `anthropic_beta_bedrock_memory_stores` data source, which lists memory stores, the optional `betas` argument is a List of String whose values are sent in the `anthropic-beta` header in addition to two other things. One is `managed-agents-2026-04-01`, which is always sent. The other is whatever the provider's own `betas` contains. You don't need to repeat either of them in the data source block. Use the data source's `betas` only for further header values, and leave it out when you have none to add.